Finding the cheapest room at one particular hotel and comparing prices across a whole city in search of the best value are different tasks, one starting from a chosen property and the other from a destination. A Claude user can ask for either through the same marketplace integration, which searches hotel deals inside Claude and is called Super.com.